"Connecting with MCP clients" is the third part of the Claude Academy course "Introduction to Model Context Protocol". MCP is short for Model Context Protocol. The part contains five lessons, which run in this sequence: "Implementing a client", "Defining resources", "Accessing resources", "Defining prompts" and "Prompts in the client". With five lessons, it has more entries than any other part of the course.